`str_replace_based_edit_tool` is the request name of the text editor tool, which allows Claude to work directly with a code base. Its uses run from debugging to automated documentation. Developers can build it into an IDE or other development tools, set up a code review system in which Claude makes improvements, create a debugging assistant that helps diagnose and fix issues, or have Claude help convert files from one format to another.